**My script for switching plugin versions in Claude Enterprise gets 403 on some plugins, 404 on others, and sometimes `scan_pending` or `scan_failed`. What does each one mean?**

On `POST /v1/organizations/plugins/{plugin_id}`, the Plugins API call that sets which version members are served, they break down like this:

- `403`: the plugin is owned by a member. This endpoint is for organization-owned plugins.
- `404`: the `served_version_id` you sent is not a version of that plugin. Get a valid ID from `GET /v1/organizations/plugins/{plugin_id}/versions`.
- `409 scan_pending` or `400 scan_failed`: content scanning is on, and the version is not one that members can be served.

With scanning on, being stored is therefore not enough for a version to be selected; it also has to be servable to members.